Before typing out a hiring request, the manager of a landscaping company wants to know which details are worth including. The worked example for the job-post-builder skill, part of Anthropic's Small Business plugin, lists what Claude pulls from the user's message in Phase 1, its first step.

Claude extracts nine fields: role title, team or function, key responsibilities, must-haves, nice-to-haves, location, compensation, interview process and offer delivery method. In the made-up sample request, the values are Senior Product Manager, payments team, owning the roadmap for the checkout experience, 5+ years of PM experience, a fintech or payments background, remote-friendly with NYC preferred, USD 160–185k base, three interview rounds, and DocuSign. The sample user supplied all of this in one ordinary paragraph, so the manager can cover the same nine points in plain sentences.